An energy utility's developer maintains an outage-map assistant and has been told to "get us signed up" for running Claude with company-owned storage. Different teams reach Claude through different platforms, and one request form doesn't seem to serve all of them.

Access to Enterprise Frontier Safeguards (EFS), in beta, depends on the platform. On Amazon Bedrock, it comes through AWS. On Claude Models on Google Cloud (Google managed), it comes through the Anthropic account team. Otherwise the steps run through the Claude Console:

1. Open the Programs page. If it doesn't show **Enterprise Frontier Safeguards**, apply for EFS.
2. After Anthropic confirms that the organization is eligible, an Organization Admin accepts the terms from the Programs page.
3. Follow the EFS setup guide for the platform.

A developer without the Organization Admin role needs an admin for step 2.